**Worked example: pressing Stop in Linear**

A developer @mentions a Claude Managed Agent through the Linear bridge quickstart (`managed-agents/linear` in anthropics/claude-quickstarts), notices that the request was wrong, and presses Stop.

Linear sends Stop as a `prompted` event, distinguished by a field on its activity:

```
signal: "stop"
```

A bridge that read this as an ordinary prompt would launch a second session. Instead, `src/agent.ts` looks up which Claude session is working on that Linear session, sends it `user.interrupt`, and posts "Stopped." The interrupt is best effort. When the idle webhook later fires, it skips the half-finished text of the interrupted run.

Now suppose the bridge restarted between the mention and the Stop. The lookup map is the one piece of state the bridge keeps, and it lives in memory, so runs begun before the restart are unknown to it. Stop reports exactly that and does not claim a stop that never happened. Reply routing is unaffected, because it reads the session's `metadata` and never consults the map. For production, the quickstart's skill.md recommends keeping `linear_session_id → session.id` in Redis or a database.

Stop is not the only way a session can idle with unfinished text. A tool set to `always_ask` idles the session while it waits for a confirmation. The idle webhook fires, and the bridge posts whatever partial text exists. Since the bridge offers no place to approve a step, `agents/linear-assistant.md` uses `permission_policy: {type: always_allow}` on the toolset. A fork that builds approvals from Linear's `elicitation` activity and `user.tool_confirmation` should move the risky tools back to `always_ask`.